Anthropic's article "How to scale agentic coding across your engineering organization" lists six indicators that teams track to measure the impact of agentic coding tools. They are sprint throughput, task completion time, migration velocity, developer satisfaction, onboarding duration, and cross-functional efficiency. The article offers them as measures beyond lines of code written, which captures activity but not necessarily value.